**Stuck: I don't know the exact class name for a Claude feature in the C# SDK. Dig through the XML docs first?**

Write the code first. With the Anthropic C# SDK, iterating on a real `Program.cs` beats researching names through reflection or XML-doc inspection. Begin with a minimal request that compiles:

```csharp
using System;
using Anthropic;
using Anthropic.Models.Messages;

AnthropicClient client = new();

var message = await client.Messages.Create(new MessageCreateParams
{
    Model = "claude-opus-5-6",
    MaxTokens = 1024,
    Messages = [ new UserMessageParam { Content = "Hello, Claude" } ],
});

Console.WriteLine(message);
```

Add the feature's fields, guessing names from the SDK's pattern: non-beta tool classes follow `Tool*` in `Anthropic.Models.Messages`, and beta ones follow `BetaTool*` in `Anthropic.Models.Beta.Messages`. Then build. A wrong member name produces an error like `CS1061: 'X' does not contain a definition for 'Y'`, which points at what to fix.